**I've tuned a lot of systems and my gut says trimming this prompt saves about two seconds per Claude API task. Fine to put "~2s" in the ticket?**

Leave the number out until you have timed the change. Figures in seconds for a Claude API workload come only from actual timing, and "~2s" in a ticket reads like a measurement even though it is an estimate. Size an untimed change as largest, medium or small instead, for example "trim the prompt: medium". When you do time it, run the current setup beside the change, on the same tasks and from the same client, because latency varies with traffic load and time of day. If the difference falls inside the noise, report "can't tell".